**Why is every workflow called `custom` in my traces?**

*Q: Hi! I wrote a few workflows in Claude Code and gave them nice names, but the model request spans label them all `custom`. How do I tell the runs apart?*

`workflow.name` on the `claude_code.llm_request` span holds the name of the workflow that spawned the agent, but Claude Code replaces user-authored names with `custom` unless you set:

```bash
export OTEL_LOG_TOOL_DETAILS=1
```

To separate individual runs you don't need that variable. `workflow.run_id` identifies the Workflow tool run that spawned the agent, its value starts with `wf_`, and it isn't gated. Agents that no workflow spawned don't have `workflow.run_id` at all, so its presence also tells you which requests came from workflow agents. These attributes belong to Claude Code's tracing beta.